**Q: My plugin `my-plugin` ships an MCP server under the key `db`. I wrote a Claude Code hook with the matcher `mcp__db__.*` and it never triggers. What did I miss?**

Tools from a plugin-bundled MCP server carry a scoped server segment that includes the plugin name: `mcp__plugin_<plugin-name>_<server-name>__<tool>`. A matcher written against the bare server key never fires for them.

In your case, a `query` tool appears as `mcp__plugin_my-plugin_db__query`. To cover every tool from that server, write:

```json
"matcher": "mcp__plugin_my-plugin_db__.*"
```

The scoped name also applies to a handler's `if` field, the per-handler filter for tool events. If you narrow a handler to the `query` tool there, refer to it as `mcp__plugin_my-plugin_db__query` rather than by a name built from `db` alone.